The key exists. A developer at a mining company created it this morning in the company's own key management service, meaning to use it for an internal tool that summarizes drill-site reports. Yet the workspace settings in the Claude Console don't offer it as a choice.

One step is missing: registration. With Enterprise Frontier Safeguards (EFS), in beta on Claude Platform, using a customer-managed key (a key that lives in your own key management service) takes two actions before any workspace can select it:

1. Create the key in your own key management service.
2. Register it with Anthropic: open the Claude Console's Data retention page, select **Organization** at the top, and add it under **Encryption keys**.

Once both are done, the key can be selected under **Encryption key** for the workspace. Attaching it is permanent. The key is also optional, since a workspace without one uses an Anthropic-managed key.